# One question first: triage for platforms that offer EFS

Each symptom below, seen by a platform offering Enterprise Frontier Safeguards (EFS) on Claude Platform, has a single question that decides the next move.

**`access_transparency_not_approved`: which workspace sent it?** A workspace with EFS on can return this code, and so can your workspace without EFS. In the second case, follow the rules for customers without EFS.

**`storage` stays `inactive`: what terms did we have when we marked this customer?** A mark, which records a customer as eligible, leaves `storage` inactive if you made it with only the zero data retention (ZDR) terms. The status can also stay `pending`. Take any other cause to your Anthropic account team, or to the Anthropic sales team if you don't have one.

**403 when responding to a Safety Case: who reviews it?** If the customer reviews that Safety Case from their own bucket, the response is theirs to give.

**404 when reading a message: who holds the bucket?** If you do, look in it for the message's Transcript. If the customer does, they review it. Another attempt is pointless in two situations. An access token can't read a message in the organization that carries your customers' traffic. A message from a workspace that is or was linked to a user profile can't be read with any key or access token.

**403 or 404 when registering a webhook endpoint: is it a documented organization webhook error?** Check those errors first, and ask your account team about anything they leave unexplained.